# Briefing: Raw Media Access for a Zoom Meeting SDK Bot

**Subject.** Raw recording as described in the Meeting SDK Bot (Linux) guide, which belongs to the partner-built Zoom plugin for Claude in anthropics/knowledge-work-plugins. Raw recording means the bot itself receives the meeting's audio and video data.

**When it applies.** The guide calls for raw recording whenever the bot must process media or persist it on its own. A bot that writes its own audio and video files is the stated case. The path pairs `StartRawRecording()` with raw audio and video delegates and relies on the Linux version of the `zoom-meeting-sdk` skill.

**What must be enabled first.** The Raw Data entitlement is a listed prerequisite. It is switched on under Admin → Account Settings → Meeting → "Allow access to raw data".

**Order of calls.** Once the bot has joined, the guide's automatic flow runs as follows:

```text
  -> CanStartRawRecording()
  -> StartRawRecording()
  -> subscribe raw audio/video
  -> write PCM/YUV or forward to AI pipeline
```

The start call belongs to the recording controller, and its full name is `IMeetingRecordingController::StartRawRecording()`. `CanStartRawRecording()` comes before it.

**What arrives.** Each medium has its own delegate, the SDK interface through which data is delivered to the bot. `IZoomSDKAudioRawDataDelegate` supplies audio as PCM data, and `IZoomSDKVideoRawDataDelegate` supplies video as YUV420 frames.

**Where it goes.** The final step offers two outcomes: the bot writes the PCM and YUV data out, or it passes the data along to an AI pipeline.